Start-up model checks are requests that Claude Code, Anthropic's agentic coding tool, makes at launch to check models on providers such as Bedrock, Vertex and Mantle. Release 2.1.285 changed these checks on those three providers so that they identify themselves as Claude Code, in the same way that other Claude Code requests do.